**Decision guide: delivering an Agent Skill**

Adding Agent Skills support to an agent or development tool raises three questions about activation, the step that puts a skill's `SKILL.md` instructions in front of a model.

**Who can trigger the skill?**
The model can activate a skill by its own judgment, and users should be able to do so directly as well. For users, the usual design is a slash command or mention, `/skill-name` or `$skill-name`, that the harness (the agent software around the model) intercepts. No particular syntax is required, so pick one that fits your product.

**Should the YAML frontmatter be included?**
- If the model activates skills by reading `SKILL.md` with a file-read tool, it gets the raw file, so the frontmatter comes along naturally.
- If you have a dedicated activation tool, you can return either the full file or only the markdown body.
- A reason to keep the frontmatter is that it may hold fields useful at activation, such as `compatibility`, whose environment requirements could inform how the model executes the instructions.

Full-file delivery and body-only delivery both work in practice.

**Where does the skill run?**
Ordinarily the instructions are injected into the main conversation. The alternative is subagent delegation: a separate subagent session receives the instructions, does the task and reports a summary of its work to the main conversation. Consider it when a skill's workflow is complex enough to benefit from a dedicated, focused session. Delegation is optional and advanced, and only some clients support it.